**Where do I get the work ID to stop a self-hosted Managed Agents session?**

*My ops laptop has no `ANTHROPIC_WORK_ID`, and when I try List Work Items with our organization API key the call is rejected. What am I missing?*

Two separate things are going on. First, operations tooling runs outside the worker host, so `ANTHROPIC_WORK_ID` isn't populated for you. Set it to the target work item's ID before calling the stop endpoint in self-hosted Claude Managed Agents (beta).

Second, List Work Items refuses the organization API key, even though the stop and queue statistics endpoints accept it. Look up the ID using the environment key, sent as a bearer token:

```
Authorization: Bearer $ANTHROPIC_ENVIRONMENT_KEY
```